**Squaring a number that the conversation never mentions**

A request to `claude-opus-5-6` holds one user message, with no earlier turns and no number in it, and asks for the square of the value in `/tmp/number.txt`. This works because a previous request (`response1`) had the code execution tool write a random number to that path in a new container, and the file is still there. The link between the two calls is the container ID rather than the message history. The Claude API calls this container reuse, and it is unavailable once the container has expired.

```python
response2 = client.messages.create(
    container=response1.container.id,
    model="claude-opus-5-6",
    max_tokens=4096,
    messages=[
        {
            "role": "user",
            "content": "Read the number from '/tmp/number.txt' and calculate its square",
        }
    ],
    tools=[{"type": "code_execution_20250825", "name": "code_execution"}],
)
```